**Who claims what: an annotated list of life sciences statements about Claude**

Anthropic's Claude for Life Science Teams page mixes Anthropic's own claims with quotations from other organizations. Each entry below gives the speaker, the claim and its scope.

1. **Anthropic, on benchmarks.** With Opus 4.8, Claude shows notable improvements in biology benchmarks including BioPipelineBench, single-cell RNA analysis and structural biology. *Scope:* the claim is tied to that model version.

2. **Schrödinger, on speed.** Claude Code turns ideas into working code in minutes instead of hours, letting the company move up to 10x faster. *Scope:* it applies to "the projects where it fits best," and the 10x figure holds "in some cases."

3. **Sanofi, on adoption.** A majority of employees use Claude daily inside the internal Concierge app, and process optimization is producing significant efficiency gains across the value chain. *Scope:* Sanofi credits Claude paired with internal knowledge libraries, which it says has become integral to its AI-driven transformation.

4. **EvolutionaryScale, on reasoning.** Anthropic's frontier models speed up its ability to reason about complex biological data and turn that data into scientific insight. *Scope:* the speaker is building AI systems to model the living world, and it names no model version.

5. **PwC, on operations.** PwC pairs its deep sector insight with Claude's agentic intelligence to reimagine how clinical, regulatory and commercial teams operate. *Scope:* PwC frames this through its belief that responsible AI is "a trust imperative" and not just a technology opportunity.